Imagine an MCP server that one team should use and other members of the Claude Enterprise organization should not. Reaching it through an MCP tunnel won't enforce that limit, because Claude can call the server's route for any member. A route is the way the tunnel's proxy forwards a decrypted request to a server. The place to decide which members get in is the MCP server's own access restrictions.